The Compliance Access Key (`sk-ant-api01-...`) is the Compliance API credential with the widest reach. Besides the Activity Feed, it is used for chats, files, projects, users, organization metadata, organization settings, and sessions in apps such as Cowork and Claude Code. Only organizations that belong to a Claude Enterprise tenant can obtain one. The Console Admin API key (`sk-ant-admin01-...`) is narrower: within the Compliance API it is limited to the Activity Feed and Safety Cases.